While folding laundry, Tomasz wonders how sourdough starters work. He has been typing a question, reading the reply, putting the phone down and picking it up again when the next question arrives. Half of each answer covers things he already knows, and he wishes he could cut in.

Voice mode in Claude removes that routine. It is a spoken conversation: Tomasz talks, Claude talks back, and the keyboard is never needed. If Claude begins heading somewhere he did not intend, such as the history of bread when he asked about feeding schedules, he can interrupt it mid-sentence.

Follow-up questions work as they would with a person. The moment "why does mine smell sour?" occurs to him, he can say it aloud and the exchange carries on from there.